When several Model Context Protocol (MCP) servers implement similar functionality, deciding which one a client or end user should prefer is not something the maintainers of the official catalog take on. Ordering implementations by merit, or selecting among them on someone else's behalf, is explicitly excluded from the scope of the body that runs that catalog, the MCP Registry Working Group.